Finished tutoring conversations are piling up in a language-learning app. The developer wants to freeze some for later review, wipe the rest, and finds that the cleanup does nothing for sessions where the agent is still working.

Claude Managed Agents (beta) offers two ways to close a session. Archiving preserves the session's history and blocks any new events, which suits the conversations kept for review. Deleting cannot be reversed, and it removes the session record, its events, and its sandbox.

Neither operation is available while a session is running. The cleanup job must wait until the session is `idle`. To stop an active one, send the `user.interrupt` event, and if workflow runs are open, also send a `user.message` asking the agent to stop them. Archive once the session is `idle`, and delete it only when nobody needs the history.